The feature-risk-assessment skill in Anthropic's `product-legal` plugin begins by checking `## Matter workspaces` in the practice-level CLAUDE.md. When `Enabled` is `✗`, the default for in-house users, it uses practice-level context and the matter machinery stays invisible. When workspaces are enabled but no matter is active, it asks the user to run `/product-legal:matter-workspace switch <slug>` or say `practice-level`. It loads the active matter's `matter.md` for context and overrides, and writes outputs to `~/.claude/plugins/config/claude-for-legal/product-legal/matters/<matter-slug>/`. Files from another matter are never read unless `Cross-matter context` is `on`.